**Why do I still see search results with `response_inclusion` set to excluded?**

*Using `web_search_20260318` on the Claude Messages API. I thought "excluded" removed every search result block, but some still come back whole.*

The setting has a narrower reach than that. On `web_search_20260318` and later, `"response_inclusion": "excluded"` removes only the search blocks consumed by a completed code execution call in the same response. Two kinds of results are always returned in full, whatever value you set. The first is results from direct calls, where Claude calls web search without going through code execution. The second is results from code execution calls that paused before completing. The API keeps both so that you can send them back in your next request.